"Is server-side conversation storage worth it for us?" asks a developer whose database operations bot starts backup restores that usually run for twenty minutes. Users say little while they wait.

On the Messages API, that storage is the message thread, a beta feature enabled by the `thread` field and the `message-threads-2026-08-12` header. Its benefit is small requests, because only new messages are sent. A thread expires 5 minutes after its last request, though. When an async tool call outlasts the thread, the request carrying the call's late result returns a 404, and the whole conversation has to be replayed anyway.

If that would happen to most late results, as it would for this bot, send the conversation without `thread`. Each request then carries the full `messages`, `system` and `tools`.